`poor` is the lowest value of `read_confidence`, the mark that Claude for Manufacturing's daily-production-report skill has Claude set after reading a floor plan for the floor view, its schematic of the plant's machines. It signals a plan that cannot be read reliably: more than a quarter of the machines have `unsure` labels, or the text cannot be read at normal size. The quarter is a starting cutoff, not a plant-set value. On `poor`, the skill tells Claude to stop the setup turn and ask for a clearer plan.